At a furniture wholesaler, the procurement manager keeps the shipping agreements in order. This month one has to be added, one changed and an old one removed, and he asks whether all of that can be done from a chat.

The Sendcloud plugin for Claude lists six contract tools in the Claude marketplace. For adding there is `contracts_scp_post_create_contract`, for updating `contracts_scp_patch_contract`, and for removal `contracts_scp_delete_contract`. Reading is covered by `contracts_scp_get_all_contracts`, which lists contracts, and `contracts_scp_get_specific_contract`, which fetches a single one. The sixth, `contracts_scp_get_all_contracts_schemas`, gets the contract schemas. He connects his Sendcloud account to Claude and makes his requests in the conversation; according to the listing, access follows the Sendcloud permissions he already has.